**Minimal Python call with Claude's text editor tool turned on?**

This request uses the Anthropic Python SDK and `claude-opus-5-6`:

```python
client = anthropic.Anthropic()

response = client.messages.create(
    model="claude-opus-5-6",
    max_tokens=1024,
    tools=[
        {
            "type": "text_editor_20250728",
            "name": "str_replace_based_edit_tool",
            "max_characters": 10000,
        }
    ],
    messages=[
        {
            "role": "user",
            "content": "There's a syntax error in my primes.py file. Can you help me fix it?",
        }
    ],
)

print(response)
```

The single entry in `tools` enables the text editor tool, Anthropic's client-side tool for viewing and editing files. Its `type` gives the tool version and its `name` is `str_replace_based_edit_tool`. The `max_characters` line is optional, controls truncation when viewing large files, and needs `text_editor_20250728` or later. This call alone edits nothing: your application has to run the commands that Claude requests in `tool_use` blocks and return the results.